**Does `auth` behave the same way on update for all four Claude Tag credential types?**

It doesn't. In the Claude Tag API (beta, Claude Enterprise organizations only), `bearer` and `basic` credentials treat a sent `auth` as a full replacement of the object. The `gcp_service_account_key` and `oauth2_jwt_bearer` types change only the fields you include, and `null` resets an optional field. Changing a setting in `auth` also requires the secret, or the API returns `400` with `credential_auth_required`.

One rule is shared by all four: any `auth` that you send must carry the credential's existing `type`. The type is fixed. Moving a service from one type to another means deleting the credential and adding a new one.